Turning more of a WordPress site's visits into qualified leads, quote requests, demo bookings and subscribers is the stated goal of a Claude marketplace plugin that audits a site URL. Anyone reading its output should know that the results can suggest signing up for free to Poptin's own service, or can bring up Poptin's paid plans. The plugin is listed as WordPress Lead Generation & CRO - Automations.app.